Escaping mistakes are kept out of outgoing messages in Anthropic's iMessage plugin for Claude Code by the way values reach the send script: both the text and the chat GUID travel through argv. The plugin's README describes the result as "no escaping footgun". The script that receives them is `tell application "Messages" to send …`, which the plugin executes with `osascript`.